**Hooks versus `CLAUDE.md` lines in Claude Code**

A hook is a configured instruction that Claude Code applies itself, while a `CLAUDE.md` line is written guidance that Claude reads and decides on. One sign shows that a line should move: the user keeps adding emphasis to it and Claude still misses it, which means it belongs in a hook. The reverse also holds. Hooks that exist for mere preferences should be deleted so that Claude can decide.